Shell scripts run everything at a craft brewery's batch-planning tool, and its developer pastes one block of JSON headers into each call to Claude Managed Agents (beta). Now a text document of brewing notes has to go up from a laptop, and the question is whether the same block applies. It does not. On Claude Platform, a file is uploaded to `/v1/files` as a form, using cURL's `-F` flag with a field named `file`:

```bash
curl -X POST https://api.anthropic.com/v1/files \
  -H "x-api-key: $ANTHROPIC_API_KEY" \
  -H "anthropic-version: 2026-10-21" \
  -F "file=@path/to/file.txt"
```

Just two headers are sent, `x-api-key` and `anthropic-version: 2026-10-21`. The common Managed Agents set also has `Content-Type: application/json` and `anthropic-beta: managed-agents-2026-04-01`, and this upload leaves both of those out. The developer replaces `path/to/file.txt` with the location of the notes and keeps the `@`.